# Design note: telling parallel Claude Code sessions apart

**Goal.** A developer keeps several Claude Code sessions open and wants each status line, the script-driven bar at the bottom of the interface, to identify its session. All inputs come from the JSON that Claude Code passes to the script on stdin.

**Primary label.** The design uses `session_name`. Claude Code fills it with the custom name given through the `--name` flag or `/rename` and, lacking one, with the AI-generated title. Because the default display name (for example `my-app-3f`) never populates the field, a session with no custom name and no title has no `session_name`. The fallback is `session_id`, the unique session identifier.

**Model and build.** `model.display_name` is the readable label and `model.id` is the identifier. `version` reports the Claude Code version, and `output_style.name` names the current output style. `transcript_path` points to the conversation transcript file and is left off the bar because of its length.

**Directory.** The script reads `workspace.current_dir` rather than `cwd`. Both hold the same value, and the former is preferred for consistency with `workspace.project_dir`, the directory where Claude Code was launched. The working directory can change mid-session, so the bar shows both paths when they differ.

**Telemetry lookup.** An optional segment prints `prompt_id`, the UUID of the user prompt currently being processed. It matches the `prompt.id` attribute on OpenTelemetry events, which lets the developer find the events for that prompt. The segment stays hidden until the first user input, since the field is absent before then.